**`run_eval(dataset)`**

`run_eval(dataset)` is the Python function that coordinates the entire evaluation process in the Claude Academy course "Building with the Claude API". It loops over the dataset, a collection of test cases, and calls `run_test_case` on each one. That function runs one test case through Claude and grades the result. `run_eval` appends every result to a list and returns that single list when the loop ends.

```python
def run_eval(dataset):
    results = []
    for test_case in dataset:
        result = run_test_case(test_case)
        results.append(result)
    return results
```